Fetching one particular version of a skill on Claude Platform requires both the skill's ID and the version. In the Skills API, the two values go into the path of a `GET` request, skill ID first. For a skill with the ID `skill_abc123`, the form is:

```
GET /v1/skills/skill_abc123/versions/{version}
```

The general pattern is `GET /v1/skills/{id}/versions/{version}`, and the operation is named Get Version. It differs from Get Skill, whose path stops at the skill ID.